**Zoom Video SDK live transcription: features**

Live transcription in the Zoom Video SDK provides real-time captions of speech, according to the Windows Video SDK example in the partner-built Zoom plugin from Anthropic's knowledge-work-plugins repository. The example lists four features: automatic speech recognition, support for multiple languages, speaker identification, and translation. Of these four, translation is the one marked as optional.